**Separate summarizer worker and chat service: which one sends the beta header?**

*Our worker asks the Claude API for on-demand compaction summaries. The chat service just replays the history afterward, so I figured only the worker has to opt in.*

Both have to. On-demand compaction is a beta, and its header value `compact-2026-09-04` belongs on two kinds of request. The first is the compaction request, the one with `"compaction": {"type": "summarize"}`. The second is every later request whose `messages` carry the `compaction` block, the signed summary that the compaction request returned. Since that block stays first in the history on every later request, your chat service sends the header on each turn of that conversation from the moment it adopts the block.